**More room for a response that ran out during tool use**

An agent that gives Claude tools through the Claude API can receive a response that breaks off because it reached the token limit set in the request. The right move is to send that request again with the limit raised. The parameter to increase is `max_tokens`, and the matching stop reason that identifies this kind of truncation is also called `max_tokens`.